**Q: I'm getting `models = null` on the batch entry from `anthropic_rate_limits`. I think that's expected rather than a bug. Is it?**

It is expected. In this data source of the Anthropic Terraform provider, an item's `models` attribute is `null` whenever `group.type` is not `"model_group"`, and a batch entry belongs to the Message Batches API group rather than to a family of models.

For model-group entries, `models` is a list of strings with the model names that the entry's limits apply to, aliases included. The list covers the models that your organization has access to. Two organizations can therefore see different `models` lists for their entries.